# Review: An Install Dialog Checked Against SEP-1024

A team building a Model Context Protocol (MCP) client submits this design for one-click installation of local MCP servers:

> The dialog shows the server's name and the first line of the install command, with the rest cut off. Arguments are hidden to keep it tidy. Its only button is "Install." If the user does nothing, installation starts after a short delay.

The review measures it against SEP-1024 (created 2025-07-22, Final), whose best practice is explicit user consent before any local server installation command runs, plus complete command transparency.

**Cut-off command: blocking.** The dialog MUST show the exact command that will be executed, without truncation.

**Hidden arguments: blocking.** All arguments and parameters have to be displayed. Hiding them recreates the lack of visibility that SEP-1024 named as an attack vector, where users do not know what runs on their systems and face data exfiltration, system compromise or privilege escalation.

**No warning: blocking.** A clear warning that the operation may be potentially dangerous is a required part of the dialog.

**Single button: blocking.** Clicking "Install" is a valid affirmative action, as a checkbox would be, but the client MUST also provide an option to cancel.

**Automatic start: blocking.** Inaction is not approval. The client must not proceed if consent is denied or not provided. Starting on a timer amounts to silent command execution, in which embedded commands run without user review or consent.

After these fixes, the team should confirm the design against the current MCP specification and its changelog, since SEP-1024 does not reflect later protocol changes.